Getting the number of rows in every table of a connected data warehouse can be done by repeating one short statement per table:

```sql
SELECT COUNT(*) FROM table_name
```

Here `table_name` stands for whichever table is being counted on that run. This per-table approach is the general row-count pattern listed among the schema exploration queries of `/explore-data`, the dataset profiling skill in the Data Analyst plugin of Anthropic's knowledge-work-plugins GitHub repository.